A support ticket titled "Bug: headquarters account not selectable" is half written at a chain of language schools on Claude Enterprise. The developer, who is setting up an Admin API key in Claude Console, sees the organizations for the individual product teams and nothing for the company above them.

The ticket can be discarded, since this is expected behavior. A Claude Enterprise parent organization centralizes identity across all linked organizations and carries no workloads. It does not appear in Claude Console at all, which lists only the Claude Console organizations linked beneath the parent.

To call the Compliance API, the developer has two routes. For full access, the primary owner or an organization owner creates a Compliance Access Key in claude.ai. For the Activity Feed of organization events, an organization admin creates a Console Admin API key in Claude Console while the Compliance API is enabled.